**Code review: a batch results reader that assumes success**

A teammate submitted this TypeScript for collecting output from the Claude Message Batches API, the asynchronous way to run Messages API requests, using `@anthropic-ai/sdk`. Here `client` is an `Anthropic` instance and `messageBatch` is the batch returned at creation.

```typescript
for await (const result of await client.messages.batches.results(messageBatch.id)) {
  console.log(result.result.message.content);
}
```

The iteration is right: `client.messages.batches.results` is awaited, then consumed with `for await`. Three things need changing.

First, the code never checks `result.result.type`. That field is one of `succeeded`, `errored`, `canceled` or `expired`, and the response message should be read in the `succeeded` case.

Second, it drops `result.custom_id`, the label given to the original request. Without it the log does not say which input an answer belongs to.

Third, `content` is a list of blocks. Text comes from `block.text` on blocks whose `type` is `"text"`.

Suggested revision:

```typescript
for await (const result of await client.messages.batches.results(messageBatch.id)) {
  switch (result.result.type) {
    case "succeeded":
      for (const block of result.result.message.content) {
        if (block.type === "text") console.log(result.custom_id, block.text);
      }
      break;
    case "errored": {
      const apiError = result.result.error.error;
      const invalid = apiError.type === "invalid_request_error";
      console.log(result.custom_id, invalid ? "fix, then retry" : "safe to retry");
      break;
    }
    case "canceled":
      console.log(result.custom_id, "canceled");
      break;
    case "expired":
      console.log(result.custom_id, "resubmit");
      break;
  }
}
```

Note the doubled path `result.result.error.error` for the API error. An `invalid_request_error` there signals a validation problem to correct before another attempt, any other type is handled as a server error that can be retried, and expired requests are submitted again.